**Q: I've built plenty of agents but never benchmarked memory. What's a clean way to test whether the Claude API memory tool helps?**

Run one follow-up task twice and change only the storage backend. The Claude Cookbook's context engineering notebook tests `memory_20250818`, the client-side memory tool, this way in Python. `run_research_session` and `MemoryToolHandler` are the notebook's own helper and file-backed handler, `S2_TASK` is the follow-up prompt, and `memory` is the handler that holds the earlier session's notes:

```python
empty_memory = MemoryToolHandler()
memory_s2_without = run_research_session(
    S2_TASK, memory_handler=empty_memory, max_turns=12, label="memory/s2-without",
)
memory_s2 = run_research_session(
    S2_TASK, memory_handler=memory, max_turns=12, label="memory/s2-with",
)
```

Then compare file reads and context size. In the recorded runs, the empty-memory session read eight review documents and reached about 333,000 tokens, while the session with notes read four and stood at about 170,000 after its reads.